**Q: For payables aging in QuickBooks, I'd just use the AP aging summary, same as the AR one. That's what report-builder does, right?**

It does not. The report-builder skill in Anthropic's small-business plugin tells Claude never to use the QuickBooks accounts payable (AP) aging summary. The skill describes a defect in that tool: it nets vendor credits into the aging buckets and reports negative overdue totals. Claude is told to call the detail tool, `qbo_accounting_get_ap_aging_detail`, and to bucket the returned rows itself. The call must be constrained by `vendor_name` or `due_before`. The skill notes that AP aging is a smaller report than receivables aging but grows the same way, so narrowing it by vendor or due date still applies.